**I'm drawing the sequence diagram for our Claude batch integration before writing any code. Which steps belong on it?**

Three steps cover the Message Batches API:

1. You submit a set of Messages requests, and the system creates a new Message Batch from them.
2. The system processes that batch asynchronously. Each request is handled independently of the others.
3. Your code polls the status of the batch. Once processing has ended for all requests, you retrieve the results.

On the diagram, submission and retrieval are separate interactions with a polling loop between them. Steps 1 and 3 involve your application, while step 2 happens on the platform's side.